**Decision guide: reading, changing or clearing the Claude Code RBAC Group default**

This guide matches common tasks to the two RBAC Group Default endpoints in Anthropic's beta organization API. Both endpoints act on the default Claude Code managed settings and share the path `/v1/organizations/claude_code/managed_settings/rbac_group_default`.

**Is the default the right thing to work on?** It is when the members in question belong to none of the RBAC Groups listed in `rbac_group_order`. In `rbac_groups` mode, those members receive the default Claude Code managed settings.

**Which call fits the task?**

| Task | Method | Endpoint name |
|---|---|---|
| See the default settings | GET | Get RBAC Group Default Claude Code Managed Settings |
| Set the default settings | POST | Update RBAC Group Default Claude Code Managed Settings |
| Replace the default settings | POST | Update RBAC Group Default Claude Code Managed Settings |
| Clear the default settings with `null` | POST | Update RBAC Group Default Claude Code Managed Settings |

To find out what a member outside every group in `rbac_group_order` receives in `rbac_groups` mode, retrieve the default:

```
GET /v1/organizations/claude_code/managed_settings/rbac_group_default
```

When the default needs to be written, swapped for different settings or removed, use the update call:

```
POST /v1/organizations/claude_code/managed_settings/rbac_group_default
```

The update endpoint sets or replaces the default Claude Code managed settings, and `null` is the value that clears them. An administrator who wants to review the default before replacing it can call GET first and POST second on the same path.